`MessageDeltaUsage` is a Claude Messages API object whose token counts are cumulative. `input_tokens` counts input tokens used, `cache_creation_input_tokens` counts input tokens used to create the cache entry, `cache_read_input_tokens` counts input tokens read from the cache, and `output_tokens` counts output tokens used. Each of the three input counts may be null and has a minimum of 0, whereas `output_tokens` is always a number.

```
cache_creation_input_tokens: number or null
cache_read_input_tokens: number or null
input_tokens: number or null
output_tokens: number
```